**Q: I'm new to all this, so sorry if it's basic. If Claude drafts something for a client, who is actually on the hook for it? Does it count as advice from Claude?**

The firm is responsible, and it does not count as advice from Claude. Anthropic's guide "The AI investment firm" states that Claude doesn't provide investment, legal, tax or compliance advice, and that each firm remains responsible for its decisions and its regulatory obligations.

The guide pairs this with a human sign-off. A person reviews and approves the work before it goes to a client, gets filed or is acted on. The draft you describe would need that review and approval before the client receives it.